**I'm new to the Zoom Meeting SDK on Windows. Once I have the chat controller, how does my code find out that someone posted a message?**

You register a listener object with the controller. The Windows chat example in the Zoom plugin (partner-built, in Anthropic's knowledge-work-plugins GitHub repository) defines a class, `MeetingChatEventListener`, that implements the `IMeetingChatCtrlEvent` interface, including `onChatMsgNotification` for new messages. It creates an instance and passes it to `SetEvent` on the `IMeetingChatController`, held here in `g_chatController`. `SetEvent` returns an `SDKError`, and the example logs a failure and returns when the value is not `SDKERR_SUCCESS`.

```cpp
g_chatListener = new MeetingChatEventListener();
SDKError err = g_chatController->SetEvent(g_chatListener);
if (err != SDKERR_SUCCESS) {
    std::cerr << "Failed to set chat event listener: " << err << std::endl;
    return;
}
```